**Q: Claude Code asks whether I trust a folder whenever I open someone else's repo, and I always click yes. It's only about reading files, isn't it?**

It's about more than reading. Once you trust a folder in Claude Code, its files can run commands on your computer, for example through hooks and through the `apiKeyHelper` setting.

Before you trust a repository you didn't write, read each `.claude/` folder and each `.mcp.json` file in it. Don't stop at the top level, because the ones in subdirectories need the same review. Accept the workspace trust dialog only after you have read them and are comfortable with what they can run.